How closely do published numbers match a subtitle translation tool's own traffic? Its developer wants to know before trusting figures about what one mid-chat tweak costs.

The conditions of Anthropic's October 20, 2026 prompt caching test give the comparison points. It ran on the Claude Messages API with no tools, adaptive thinking, each model's default effort, the 5-minute cache, a cache breakpoint on the system prompt, and automatic caching. The models were Claude Fable 5.1, Claude Opus 5.5, Claude Sonnet 5.5, and Claude Haiku 5.5. Each conversation held about 101,000 tokens, including a 20,000-token system prompt and 13 user turns of filler text. Each measured request carried one change, and two conversations per model gave the same result.

If the translation tool defines tools or uses another cache duration, it differs from that setup, and its own `usage` fields show the tokens read and written.